Session budgets are what clients should set on every self-hosted Claude Managed Agents session whose agent has dynamic workflows (beta). The amount is in cents, so "500" means $5. A budget matters because one workflow run, an agent-written script that starts many agents, can by default start 1,000 agents and last about a day. The limit can be overshot. When the session reaches it, each running agent finishes its current model request, so a run can spend several times a small budget.